"My handler never matches," a developer at a translation agency complains. Her agent localizes product manuals and sometimes halts until a project manager approves a step. She wants a chat alert at those moments, and she copied the name for her notification handler from the session's event list.

Claude Managed Agents (beta) uses two similar names for a session going idle:

```
webhook:        session.status_idled
session event:  session.status_idle
```

Her webhook subscription and handler need `session.status_idled`, ending in "d". The shorter `session.status_idle` is the name to use when listing a session's events.

The webhook fires every time a session goes idle, whatever the reason. Waiting for approval is only one such reason, so a delivery does not prove that a manager is needed. She should verify the delivery's signature, then read the session's latest `session.status_idle` event to learn the cause.